`task_budget` is the Claude API setting that gives Claude an advisory token allowance for an agentic loop. It goes inside `output_config`, and because task budgets are in beta, the request also includes the `task-budgets-2026-03-13` header. This Python SDK example streams a claude-opus-5-6 request with a 64,000-token budget:

```python
client = anthropic.Anthropic()

with client.beta.messages.stream(
    model="claude-opus-5-6",
    max_tokens=128000,
    output_config={
        "effort": "high",
        "task_budget": {"type": "tokens", "total": 64000},
    },
    messages=[
        {"role": "user", "content": "Review the codebase and propose a refactor plan."}
    ],
    betas=["task-budgets-2026-03-13"],
) as stream:
    response = stream.get_final_message()

print(response.usage)
```